A backend developer named Priya uses Claude Desktop on 3P to refactor a billing service. She wants Claude to keep working through the job, and she also wants something to look at its actions and stop the dangerous ones.

Auto mode fits this need. In Auto mode, a safety classifier reviews Claude's actions and blocks the ones it judges risky.

Two conditions decide whether Priya can use it. The session needs a model that supports Auto mode. Her organization's configuration must also leave the mode available, which the `autoModeEnabled` key controls. When that key is not set, Code sessions offer Auto mode, and new sessions start in it unless she has already chosen another mode or a Claude Code `permissions.defaultMode` applies.